**Polymorphic results in MCP Tasks**

"Polymorphic results" describes the two shapes a response can take once a Model Context Protocol client has declared support for the Tasks extension. A supported request such as `tools/call` may come back as the standard result, or as a `CreateTaskResult`, the task handle for long-running work, marked with `resultType: "task"`. The client must be prepared to handle either shape whenever it issues a supported request.